How can an organization make sure each future workspace that keeps Sealed Safety Data stores it in a bucket in the organization's own cloud account? Enterprise Frontier Safeguards, available in beta, calls that arrangement customer-owned storage, and the organization can make it a requirement for all such workspaces by using a policy for new workspaces.